**Q: I pay for Claude Pro, so I assume I get priority when things are busy. Correct? Also, who can use usage credits?**

That assumption is mistaken. Priority access at high traffic times isn't part of Pro, and it isn't part of Free. Claude's pricing page includes it on Max, Ultra, Team and both Enterprise plans (self-serve and sales-assisted).

Usage credits follow a different pattern, and Pro does have them. They are available on Pro, Max, Ultra and Team, and not on Free. For the two Enterprise plans they are listed as not applicable ("n/a"). Max, Ultra and Team are the plans that have both priority access and usage credits.